An employment lawyer has installed a legal plugin on a colleague's suggestion and isn't sure it fits his work, which involves no vendor deals at all.

The `commercial-legal` plugin from Anthropic's claude-for-legal repository addresses that in the first lines of setup. Its cold-start-interview skill opens with a short preamble of 3-4 lines stating that the plugin "is for people who review, negotiate, and manage commercial contracts (vendor agreements, SaaS MSAs, NDAs, renewals)." Anyone in a different area is pointed to another command:

```
/legal-builder-hub:related-skills-surfacer
```

For those who stay, the preamble describes a 2-minute quick setup and a 15-minute full setup and asks "Quick or full?" The skill tells Claude to show this preamble before asking anything else and to wait for the user's pick before showing anything more.